**Four Notion Cookbook skills in one plugin**

Four is the number of specialized skills from the Notion Cookbook that are bundled for use in Claude Code. The set consists of Spec to Implementation, Research Documentation, Meeting Intelligence, and Knowledge Capture. A user gets all four through the Notion plugin, the Claude Code plugin listed in the Claude marketplace on claude.com.